Every deploy restarts a C# podcast-editing assistant, and long sessions that had moved to a backup Claude model go back to the first model and get refused again.

The position is lost because `BetaFallbackState` lives only in memory. This object belongs to the C# SDK's client-side fallback middleware (beta), `BetaRefusalFallbackHandler`, and it remembers which entry of the fallback list took over after a refusal. To survive a restart, save its index with the session, then set that index on a new state:

```csharp
var state = BetaFallbackState.Create();
state.Index = savedIndex;
using (state.Use())
{
    // beta Create a Message call
}
```

Read `state.Index` after each response and store it again. The saved number is a position in the fallback list and not a model name. If a deploy also shortens that list, a state used with the shorter list raises an error.